Discernment, a competency of the 4D Framework in the Claude Academy course AI Fluency for Builders, applies to everything that AI produces. Learners evaluate AI-generated work, including code, across five lenses: correctness, quality, fit, experience and responsibility. They also critique AI-generated designs and user experiences with feedback specific enough to act on, so that "it works" stops being the bar.